**Need Claude Batch API rates by model for a forecast. Got a list?**

The Batch API processes requests asynchronously at 50 percent off input and output tokens. Prices are in USD per million tokens:

| Model | Batch input | Batch output |
| --- | --- | --- |
| Claude Fable 5.2, Mythos 5.2 | $4 | $20 |
| Claude Fable 5.1, Mythos 5.1, Fable 5, Mythos 5 | $5 | $25 |
| Claude Opus 5.6, 5.5 | $2 | $10 |
| Claude Opus 5, 4.8, 4.7, 4.6, 4.5 | $2.50 | $12.50 |
| Claude Sonnet 5.6, 5.5, 5 | $1 | $5 |
| Claude Sonnet 4.6 | $1.50 | $7.50 |
| Claude Haiku 4.5 | $0.50 | $2.50 |

The Mythos models have limited availability. Claude Haiku 5.5 is omitted here because its batch price depends on prompt length.